Setting up software on a laptop between meetings, a privacy counsel at a retail chain hates getting "one question" that turns out to have half a dozen parts and runs off the screen.

Anthropic's regulatory-legal plugin guards against this in its cold-start-interview skill, which runs as `/regulatory-legal:cold-start-interview`. The skill limits each turn to 2-3 questions, and it counts *answerable prompts*, subparts included. A single question with 5 subparts counts as 5 questions, so Claude cannot hide a long list inside one prompt. The practical test is whether the user can answer without scrolling; if the questions do not fit on one screen, there are too many. Where possible the skill prefers structured tap-through questions, since those need neither scrolling nor typing.